A data engineer's dashboard crashes overnight. It tries to show who was permitted to change each Claude Code secret and why, and some events have no such information at all.

The field involved is `authorization_basis`, an optional object on the four Claude Code agent proxy credential activities in the Compliance API feed (`GET /v1/compliance/activities`): created, deleted, rotated and updated. It describes how the actor was authorized to perform the action. Its absence is expected in specific cases. On `ccr_agent_proxy_credential_created`, it is absent for system-initiated operations and for credentials created via a provisioning link. On `ccr_agent_proxy_credential_rotated`, it is absent for automatic rotations that the system starts rather than a user. The fix is to check that `authorization_basis` is present and not null before reading its fields, and to display those events without an authorization column instead of failing.